Someone with permission to create service accounts, federation issuers and federation rules can let a Claude Console wizard build those resources for an Idira Secure Workload Access (SWA) workload, then copy the IDs out of the test snippet it displays. To reach the wizard, open the Workload identity page at `platform.claude.com/keys/workload-identity` and click **Connect workload**. SWA is added under **New provider** as **Custom OIDC**.